Leaving the defaults alone means that a refusal from Claude Fable 5.2 is the end of that request. A Ruby developer who wants the work to carry on with another model must ask for it explicitly. For new code, the recommended way to ask is a beta Claude API parameter handled on the server, `fallbacks`, sent through `client.beta.messages` together with the beta header `server-side-fallback-2026-07-01`. It applies on providers that have server-side support.

```ruby
client.beta.messages.create(
  model: :"claude-fable-5-2",
  max_tokens: 16000,
  messages: conversation,
  betas: ["server-side-fallback-2026-07-01"],
  fallbacks: [{model: "claude-opus-4-8"}]
)
```